Looking for an API request that tells Anthropic where to send Claude Managed Agents state-change notifications will turn up nothing, since there is no programmatic way to create or manage webhook endpoints yet. The SDK helps on the receiving side, where the beta method `client.beta.webhooks.unwrap()` verifies deliveries, but the setup itself is done in the Console. The place to do it is **Manage -> Webhooks**.